**Q: I assume the Groups tag in the Zoom Phone API is where I create and delete groups. True?**

No, that tag has no create or delete operation. The Phone reference in the partner-built Zoom plugin for Claude (anthropics/knowledge-work-plugins) lists three operations under Groups, all about a group's policies or phone settings:

```
GET   /phone/groups/{groupId}/policies/{policyType}   GetGroupPolicyDetails
PATCH /phone/groups/{groupId}/policies/{policyType}   updateGroupPolicy
GET   /phone/groups/{groupId}/settings                getGroupPhoneSettings
```

The first gets group policy details and the second updates a group policy, and both take a `policyType` in the path along with the `groupId`. The third gets the group's phone settings, and GET is the only method that the tag lists for that path.